Permission to start workflow runs is something a developer grants or withholds in an agent's configuration in Claude Managed Agents. A workflow run follows a plan, which is a program that the agent writes. Granting the permission takes this object:

```json
{ "type": "enabled" }
```

Setting the type to `"disabled"` leaves the agent unable to start runs. The beta Agents API calls this multiagent setting `BetaManagedAgentsMultiagentWorkflowsParams`.